The evaluation suite for a bird-identification expert tool uses one model as its judge, and it reports that prompting the agent to be quick cost nothing. A second judge is worth running, since Anthropic's own result shifted with the grader. The test added a time-matters sentence and an elapsed-time clock such as `[elapsed 252s]` to a single Claude Opus 5.5 agent on the Claude API, on Humanity's Last Exam, where answers are graded against reference answers.

With Claude Opus 5 as judge, the score showed no clear change: 0.9 points lower, with a 95% interval from 2.5 lower to 0.7 higher. With Claude Opus 4.6 as a second grader, the score was 1.9 points lower, and the 95% interval of 0.2 to 3.7 lower excluded zero. The developer should treat a small loss as possible.